Claude's connector dashboard is a public beta feature that Anthropic announced in the Claude changelog on June 8, 2026, under the title "See how your connector performs across Claude." It is meant for publishers: anyone who publishes a connector in the Claude connector directory gets a dashboard reporting how that connector performs across Claude products. The dashboard covers adoption, errors and latency. Viewing it takes Admin or Owner access on a Team or Enterprise plan, or access that an Enterprise Owner has delegated through a custom role.